The Claude Batch API treats `inference_geo` as a per-request value. The parameter sets where model inference runs, either `"us"` (US-based infrastructure only) or `"global"` (any available geography), and each request in a batch can specify its own choice. One batch may therefore hold both values. The parameter is supported on Claude 4.6 and later models, and requests set to `"us"` are priced at 1.1x the standard rate while `"global"` requests are not multiplied.